**When a message batch gets its results address and end time**

During processing, the sample batch on Anthropic's Message Batches API had neither a finish time nor a link to its results. The Claude Cookbook's batch processing output from October 8, 2024 (Python SDK, `client.beta.messages.batches`) showed `None` in both places for as long as the batch was `in_progress`. Once it had `ended`, the finish time was filled in, and a link following the pattern `https://api.anthropic.com/v1/messages/batches/{batch_id}/results` appeared. The finish time is the batch's `ended_at` field, and the link is its `results_url` field.